A remote MCP (Model Context Protocol) server is hosted on the internet and gives Claude tools, prompts and resources to use on a user's behalf. Such a server should always be checked for authenticity before Claude is connected to it. The recommendation for anyone adding a server to Claude as a Custom Connector is to accept only servers that come from trusted sources. Since the connector URL is supplied by the server's developer or administrator, the check belongs before that URL is entered and added in the Connectors settings.